# Reading a latency result: a tutoring app turns on thinking summaries

A tutoring app built on the Claude API made two changes in one week. First it began streaming its answers, since a student watches every request and previously saw nothing until the last output had been written. Streaming let the student begin at the first visible output. Questions on which the model thought first still opened with a blank panel for several seconds, because streaming by itself puts nothing in the thinking phase. So the team set the `display` field on the thinking configuration to stream a readable summary, the option meant for chat interfaces.

The second change should be judged on three clocks. The time until the student first sees anything is the main one, because that is what a display change is supposed to move. Time to first text (when the answer proper begins) and time to finish sit next to it.

| First sight | First text and finish | Reading |
|---|---|---|
| Earlier | Unchanged | The summary fills the wait at no observed cost. |
| Earlier | Later | The setting delayed the answer itself; the team must weigh the earlier feedback against that delay. |
| Unchanged | Any | The summary may be arriving only when thinking ends, as it does on some models, so it fills none of the gap. |

The middle row is the reason for keeping all three numbers. A display setting can push back the arrival of the answer, and a report containing only the first column would present that case as a pure gain. The third row is the reason for repeating the measurement when the app changes models, since the summary's timing depends on the model.